**Questions and Answers: Slack's Three Roles in Claude's Enterprise Offering**

Slack turns up three times on Anthropic's Claude enterprise solutions page, each time in a different role.

*Can Claude draw on Slack for context?*
Yes. Slack is one of the tools that an enterprise can connect to Claude, alongside Gmail, Google Drive and others, so that Claude has context from across the company's stack. Anthropic separately names Microsoft 365, which Claude can be used directly inside, and Google Chrome, which it can be used with.

*Can developers code from Slack?*
They can, through Claude Code. Anthropic lists four places from which teams build, debug and ship in natural language with it: the terminal, the IDE, Slack and the web.

*Is Slack also an Anthropic customer?*
It is, as a Claude Platform customer. In Slack's words, "Slack’s close collaboration with Anthropic has helped our Engineering and Product teams accelerate prototyping and model testing." Anthropic reported that summarization and recap features saved the average user 97 minutes per week.

*How does Claude Platform differ from Claude Enterprise?*
These are the two routes that Anthropic offers organizations. Claude Enterprise deploys Claude to the workforce, while Claude Platform builds Claude into the organization's own products. According to Anthropic, every surface, from business apps to developer tools, is powered by the same frontier models.